**Organization settings > Connectors: blocking interactive tools**

**Organization settings > Connectors** (https://claude.ai/admin-settings/connectors) is where an Owner on a Claude Team or Enterprise plan blocks the interactive tools that open a connector's app in conversations. The steps are:

1. Select the connector.
2. Find **Tool permission restrictions** or **Tool permissions**. If tabs appear, look under **Tools** or **Configuration**.
3. Select **Blocked** for each interactive tool.

When no tools are listed, the Owner connects the connector with their own account first. The block covers everyone in the organization who uses the connector, and users can't override it.